With `sessions.resources.update`, a running Claude Managed Agents (beta) session can receive a new `authorization_token` (the GitHub Personal Access Token) for one of its mounted `github_repository` resources. The first argument is the resource's `id`, which comes back at session creation and also from `resources.list()`. The second carries the session ID and the replacement token. TypeScript:

```ts
await client.beta.sessions.resources.update(resourceId, {
  session_id: session.id,
  authorization_token: process.env.NEW_GITHUB_TOKEN,
});
```

Changing which repos are mounted still requires a new session.